Complete paragraphs, ordinary paragraph breaks, no bold and no italics: that is the target when an analysis or report from a current Claude model should read as prose. Markdown is kept mainly for inline code, code blocks and ## or ### headings. Be careful, because on some models such strictness can remove structure the content needs. These rules open the sample prompt tagged `<avoid_excessive_markdown_and_bullet_points>`, shown here in shortened form:

````text
<avoid_excessive_markdown_and_bullet_points>
When writing reports, documents, technical explanations, analyses, or any long-form
content, write in clear, flowing prose using complete paragraphs and sentences. Use
standard paragraph breaks for organization and reserve markdown primarily for `inline
code`, code blocks (```...```), and simple headings (## and ###). Avoid using **bold**
and *italics*.
</avoid_excessive_markdown_and_bullet_points>
````